To find out why a recipe-costing agent pressed the wrong column header, a catering developer dumps the full API responses and finds clicks but no reasoning text. The agent runs Claude Opus 5.6 with the computer use toolset, `computer_toolset_20260801`.

This is the default behavior: the models that support the toolset, Claude Opus 5.6 among them, omit thinking text unless asked for it. To get it, she sets `display: "summarized"` on the thinking configuration of the request. The responses then include summarized thinking, a summary of Claude's reasoning.

That output matters because Claude might make mistakes or hallucinate when it outputs specific coordinates for an action. Reading the summary next to the logged click can help her understand what the model was trying to do and identify potential issues in the run.